**Q: Which env vars and command deploy the Renewal Watcher template?**

Renewal Watcher, the Managed Agent template in anthropics/claude-for-legal, is deployed by exporting an API key and two MCP (Model Context Protocol) connector URLs, then running the repository's deploy script with the agent's slug:

```bash
export ANTHROPIC_API_KEY=sk-ant-...
export IRONCLAD_MCP_URL=...
export GDRIVE_MCP_URL=...
# Optional — enable in the manifest if your signed agreements live here
export IMANAGE_MCP_URL=...
export DOCUSIGN_MCP_URL=...
../../scripts/deploy-managed-agent.sh renewal-watcher
```

`ANTHROPIC_API_KEY`, `IRONCLAD_MCP_URL` and `GDRIVE_MCP_URL` make up the standard set. `IMANAGE_MCP_URL` and `DOCUSIGN_MCP_URL` are optional. If signed agreements live in iManage or DocuSign, the matching connector has to be enabled in the manifest as well as given its URL.